**A new token that hasn't taken effect**

After swapping an API token, a sysadmin at a game studio finds that Claude Code sessions still send the old one. His self-hosted Agent Proxy runs on a VM under systemd, and the token sits in an `Environment=` line of the unit.

The cause is the `material` field, which names a value's source in the proxy's secrets file. The proxy reads an `env:` value only at start, so a change needs a restart. It reads a `file:` value on every request, so changes apply without one.

On a VM, secret values belong outside the unit's `Environment=` lines. He can switch to `file:` material, or use an `EnvironmentFile=` owned by root with mode 600. In that file, systemd can change values containing backslashes or quotes, so `env:` should be kept for simple tokens.